A warehouse-inventory service written in Java receives its Amazon Bedrock token from a configuration system at startup, as a string in memory. The developer has been looking for a way to force that value into an environment variable, which is unnecessary.

Anthropic's Java SDK accepts a Bedrock bearer token in code. Build the backend with `apiKey` and `region`, then pass it to the client builder:

```java
import com.anthropic.bedrock.backends.BedrockBackend;
import com.anthropic.client.AnthropicClient;
import com.anthropic.client.okhttp.AnthropicOkHttpClient;
import software.amazon.awssdk.regions.Region;

void main() {
    AnthropicClient client = AnthropicOkHttpClient.builder()
        .backend(BedrockBackend.builder()
            .apiKey("your-bearer-token")
            .region(Region.US_WEST_2)
            .build())
        .build();
}
```

`Region` comes from the AWS package `software.amazon.awssdk.regions.Region`. The token stands in for AWS credentials on the `bedrock-runtime` endpoint. When calling a model numbered 4.6 or lower, such as `us.anthropic.claude-opus-4-6-v1`, keep the SDK pinned to the last major version before API version `2026-10-21`, since sending that version can produce a 400 error.